**Query-string keys and Managed Agents vault credentials**

An API that accepts its key only as a query parameter cannot be reached with an environment variable credential from a Claude Managed Agents vault. Anything placed in `?api_key=...` stays as the opaque placeholder the sandbox holds. The road trip planner quickstart can hit this: should its agent switch to the National Park Service's `?api_key=` form, the placeholder goes out literally. The cause is the credential's `injection_location` field, whose only flags are `header` and `body`:

```
--auth '{type: environment_variable, injection_location: {header: false, body: true}}'
```